**Is there a way for a tool backend to tell who started the session behind a call from self-hosted Claude Managed Agents? And can I turn that off?**

Yes to both. With `agent_identity.actor.enabled` at its default of `true`, the server adds two claims to the token of a tool call. `actor_sub` is the subject of the caller that created the session. `actor_iss` is the `issuer_url` of the `auth.issuers` entry, the OpenID Connect issuer, that this caller signed in through. Set the key, or `CMA_AGENT_IDENTITY__ACTOR__ENABLED`, to `false` to leave them out.

Don't read them as consent. The claims identify the session's creator, and neither one means that this caller approved the specific call.